A release manager has been burned by a build pipeline reporting success while a browser tool reported something else, each in its own vocabulary. She wants to see a design in which every reader of results shares the same words and the same logic.

The Verifiable React sample in Anthropic's anthropics/cwc-workshops repository uses one verdict taxonomy: `PASS | FAIL | BLOCKED | SKIP`. Individual checks are marked `ok`, `fail`, `warn` or `probe`. One code path, `runFixture()`, produces the results; the runner follows the sequence mount → act → verify → verdict. Three consumers call it. The dashboard calls it from the "Run all" button and shows a verdict grid. An agent reaches it through `window.__verify.runAll()`. CI reaches it through `bun run verify`, which runs the vitest matrix.